**Access for the person who publishes listings**

Anneke is a partnerships manager at a company on a Claude Enterprise plan. She submits the company's public listings and wants to see how the published ones are doing, but she has no reason to edit colleagues' shared skills or connectors.

The Directory management admin permission matches her job. On the Permissions tab of a custom role, an Owner sets it to "Can manage," which lets Anneke submit and manage directory listings and view observability for listings her organization has published. Her role must be "Custom," and she must be in a group assigned to that custom role.

Directory management has no View level, so it can't be granted as read-only access. Libraries at "Can manage" also includes directory management, but it adds control over organization-shared skills, plugins, and connectors, which Anneke doesn't need.